Zero results from a query for human-access records should not be read as "our prompts bypassed the classifiers." Anthropic's automated safety systems and classifiers still process an organization's content in normal operation, and that work leaves no access record. What zero results do show is that no Anthropic employee viewed the covered content. This follows from the scope of Access Transparency, whose `anthropic_access` events in the Compliance API Activity Feed represent human access alone.